An architecture studio's lone IT contractor, Marek, has pointed Claude for Word at the company's LLM gateway. The gateway's logs show it answering, yet the answers never reach the add-in. He had added cross-origin headers to the browser's preliminary `OPTIONS` check and assumed that was enough.

The cause is CORS, the browser's rules for requests between origins. The taskpane of the Claude Office add-ins (Claude for M365) loads from `https://pivot.claude.ai`, so every call to an organization's gateway is cross-origin, and the browser silently discards any response that lacks CORS headers. Setting the header only on the `OPTIONS` preflight is insufficient. Marek's gateway must return this on every response:

```
Access-Control-Allow-Origin: https://pivot.claude.ai
```

The value `*` is also accepted. "Every response" means GET, POST and OPTIONS, and all error responses as well.